**Decision guide: where to take a Claude for Government question**

An agency running Claude for Government can learn from documentation or contact Anthropic Support. The right choice depends on what the question is and who is asking.

**You want to learn how to set up or manage your agency's deployment.** Go to the Claude for Government documentation, which covers both deployment setup and deployment management.

**You need help from Anthropic Support, and you are a Claude for Government Desktop Org Admin or Tenant Admin.** Use the specialized support process for Claude for Government. It is a prioritized path, and Anthropic designed it so that an agency's sensitive information remains secure while the agency receives assistance.

**You need Anthropic Support but hold some other role.** The prioritized path is open to Org Admins and Tenant Admins only, so the request has to go through one of them.

**You are thinking of giving sensitive details to Anthropic's AI support bot.** Don't. The Claude Help Center page that explains Claude for Government support is hosted outside the FedRAMP boundary of Claude for Government, and sensitive information should not be shared with the bot. The support process being designed with security in mind does not cancel this warning. An admin who uses the prioritized path still keeps sensitive information out of anything shared with the AI support bot.